**Sequence: how a `worker-classification` run finishes for a non-lawyer**

In Anthropic's claude-for-legal repository, the employment-legal plugin's `worker-classification` skill scores a proposed engagement against the applicable tests and compares the intended structure with the facts. For a user whose configured Role is Non-lawyer, the closing stretch runs in this order.

**First, the warning.** Before any final recommendation, Claude tells the user that classifying a worker has legal consequences. The skill's gate text lists the exposure from misclassification as back wages, taxes, benefits, penalties and private-action risk, and it adds that in several states misclassification is strict-liability.

**Second, the question.** Claude asks whether the classification call has been reviewed with an attorney. Only an explicit yes permits a final "IC viable" or "use this classification" output, where IC stands for independent contractor. Without that yes, a marked-DRAFT analysis for attorney review remains allowed.

**Third, the brief, if the answer is no.** Claude provides a brief to bring to an attorney. One of its items, "what could go wrong," identifies the misclassification theory the arrangement most likely fails on, together with any prior-audit or settlement overlay.

**Last, the decision tree.** The skill tells Claude to end with the next-steps decision tree defined under `## Outputs` in the plugin's CLAUDE.md. Its five default branches are draft the X, escalate, get more facts, watch and wait, and something else. Claude is to tailor these options to what the run produced, since they are a starting point rather than a lock-in. The skill sums up the division of work this way: "The tree is the output; the lawyer picks."